**Q: Partway through a design-review chat, my app gets an updated mockup. Could I attach the image to a `role: "system"` entry in `messages` so Claude treats it as operator context?**

You can't. In the Claude API, the content of a mid-conversation system message (a `role: "system"` entry appended to `messages[]`) is text-only, so the mockup image can't travel in it. What fits is a written instruction or state update:

```json
{"role": "system", "content": "The design was updated - the checkout button moved to the header."}
```

These messages need no beta header and work on supporting models and platforms, including Claude Opus 5.5 and Claude Mythos 5.2. They are not available on Claude Sonnet 5.